A custom tool that needs `always_ask` or `auto` has a placement requirement in self-hosted Claude Managed Agents sandboxes (beta): serve it from a process that the sandbox can't reach. Both values are permission policies, which determine whether the model's call to a tool runs. Anthropic cannot enforce a policy against code on the worker's host, so a `bash` command run by the agent could otherwise get to the tool's code or credentials directly.